**Q: I'd like a quick script that grabs one of my Managed Agents agents and shows its version history. How would that look with the Anthropic CLI?**

Two `ant` beta commands cover it. The first captures the ID of the first Claude Managed Agents agent in the list, and the second lists that agent's versions:

```sh
FIRST=$(ant beta:agents list --transform id -r --max-items 1)
ant beta:agents:versions list --agent-id "$FIRST" --transform '{version,created_at}' --format jsonl
```

In the first line, `--transform id -r` outputs the bare ID and `--max-items 1` limits the results to one. In the second, `--agent-id` receives that ID, the GJSON transform `{version,created_at}` keeps only those two fields, and `--format jsonl` writes each version as its own JSON line.